A newcomer to Claude Platform might say, "I would like to be taught how to build with Claude, step by step." Code samples and deployable applications are available elsewhere, in the Claude Cookbook and Quickstarts, but this request is for lessons. Step-by-step lessons on building with Claude are found at https://academy.claude.com/courses, the learning resource that Anthropic names Courses.